**Q: Claude Tag only answers when someone tags it, right? It's in the name.**

Not always. Claude Tag has a capability called proactivity, and it means that Claude can be allowed to reply when nobody has tagged it. Claude Academy's "Introduction to Claude Tag" course gives it a lesson of its own, "Proactivity: let Claude reply without being tagged". Tagging is still where the course starts, with the lesson "Tag Claude to see what you can do". Proactivity appears later, in the part titled "Shape how Claude works in your channels", between the lesson on memory and instructions and the one on scheduling recurring work. The term to look for when you want untagged replies from Claude is "proactivity".